Two eligibility statuses cover the unbuffered, unvalidated streaming of tool input from Claude: HIPAA is Eligible, and zero data retention is Eligible subject to restrictions for Covered Models. To know where these statuses hold, look at the path that the request goes to. The single applicable endpoint is `/v1/messages`. Both statuses on that endpoint describe fine-grained tool streaming, the Messages API feature controlled per tool by `eager_input_streaming`.